Reruns of a tau2-bench sweep can skip finished cells when each run's name encodes its model, thinking, effort and trial, as `sonnet_ton_ehigh_tr0` does. Anthropic's eval-audit-and-sweep skill recommends this naming and adds a warning about the form of the value. Because tau2 itself places results under `data/simulations/<name>/results.json`, giving it `data/simulations/sonnet_ton_ehigh_tr0` produces a double-nested folder. The bare slug is what belongs after tau2's `--save-to` flag.